**Stages of a `/cold-start-interview` Run for In-House Counsel and Firm Associates**

The litigation-legal plugin in the anthropics/claude-for-legal repository is configured through its `cold-start-interview` skill. These are the stages an in-house lawyer or a firm associate meets.

**Checking the existing file.** Claude first reads the practice profile, the CLAUDE.md at `~/.claude/plugins/config/claude-for-legal/litigation-legal/CLAUDE.md`. A missing file starts the interview. The comment `<!-- SETUP PAUSED AT: -->` prompts an offer to pick up from that section. Leftover `[PLACEHOLDER]` markers without that comment prompt an offer to begin again or continue where the placeholders start. A fully populated file is treated as already configured, and overwriting it requires `--redo` or asking the user.

**Walking the role's sections.** For in-house counsel, the questions concern a portfolio of matters, oversight of outside counsel, reserve methodology and board/audit reporting. For a firm associate, they concern case work: the matter context, the case theory and pivot fact, a seed brief in house style, and setup for eDiscovery and privilege logs.

**Working within each section.** Claude proposes defaults and records freeform overrides. It also invites the user to share seed documents, without pressing, and mentions that sharing them sharpens every downstream skill.

**Carrying forward an older profile.** The skill includes a migration rule for the old cache path, `~/.claude/plugins/cache/claude-for-legal/litigation-legal/*/CLAUDE.md`. It applies when a CLAUDE.md there is populated, with no `[PLACEHOLDER]` markers, and no such file is present at the config path. In that case Claude copies the file to the config path and shows the user what was migrated.